Enrollment week is approaching, and Diego, an infrastructure engineer at a university, expects a surge of Zoom notifications. He wants to add receiving servers freely without the extra capacity flooding Zoom's API with calls.

Two recommendations in the Zoom plugin's distributed meeting fallback reference (`anthropics/knowledge-work-plugins`) apply. The first is to keep webhook ingress, the service that receives Zoom's events, stateless, so that horizontal autoscaling is safe behind L4/L7 load balancers. In the reference's topology, ingress verifies the signature, handles URL validation and passes the event to a queue (Kafka, SQS or Rabbit), while projection workers update the meeting state store.

The second is to apply queue consumer concurrency limits to protect downstream Zoom API quotas. The reference's create worker shows one form: `runCreateWorker` takes `concurrency = 8` by default and receives that many jobs per batch. Diego can autoscale ingress and still cap how many jobs each consumer handles at once.